**Advertising client extension support on every MCP request**

From protocol version `2026-07-28` on, a Model Context Protocol (MCP) client repeats its extension support with every request it sends. Versions `2025-11-25` and earlier used the `initialize` handshake instead. In the newer form, the declaration travels in request metadata, next to the protocol version and client info:

```json
"_meta": {
  "io.modelcontextprotocol/protocolVersion": "2026-07-28",
  "io.modelcontextprotocol/clientCapabilities": {
    "extensions": {
      "io.modelcontextprotocol/ui": {
        "mimeTypes": ["text/html;profile=mcp-app"]
      }
    }
  },
  "io.modelcontextprotocol/clientInfo": {
    "name": "ExampleClient",
    "version": "1.0.0"
  }
}
```

The full path, for instance in a `tools/call` request, is `params._meta["io.modelcontextprotocol/clientCapabilities"].extensions`.